**Q: Where's the setting to switch on messaging between Claude Code sessions? I'm on Windows and can't find it.**

There isn't one to flip. Cross-session messaging, the feature that lets Claude send text from one of your Claude Code sessions to another, is on automatically once a session meets the requirements. The minimum version depends on the platform:

- macOS and Linux, including Linux inside WSL 2: Claude Code v2.1.224 or later
- Native Windows: Claude Code v2.1.234 or later

So if you run Claude Code inside WSL 2, the lower Linux number applies, while running it directly on Windows needs v2.1.234. Version isn't the only condition, since there are provider requirements too, and a session has to satisfy those as well.